# Decision Guide: Whether to Install τ-bench, and on Which Python

Attendees of Anthropic's Picking the Right Model workshop face a short chain of choices before the sweep exercise. The answers below follow `rightmodel/TAU_BENCH_SETUP.md` in the anthropics/cwc-workshops repository.

**Do you already have an eval?** If so, the setup file is not for you: point the `eval-audit-and-sweep` skill at your code. Otherwise, install tau2-bench, Sierra's benchmark for agentic tool use.

**Are the prerequisites in place?** The list has three items: Python 3.12 or 3.13, an `ANTHROPIC_API_KEY`, and `git`. The version range comes from `pyproject.toml` and is a hard requirement.

**What does `python3 --version` report?**

- *3.12:* This is the preferred version, so proceed.
- *3.13:* This is permitted, but 3.13 dropped `audioop` from the standard library and tau2's base install imports it unconditionally. Prefer 3.12 if it is available. Staying on 3.13 makes `pip install audioop-lts` mandatory after `pip install -e .`.
- *Anything else:* Hold off on installing a new Python. The guide has Claude Code list what the machine already has and pick whichever interpreter satisfies the constraint with the fewest workarounds:

```bash
which -a python3
uv python list
pyenv versions
```

In the guide's words, "The existing environment is data, not an obstacle."

**Did no installed interpreter qualify?** Download one, then prove that it runs with `python3.12 --version` before building on it. OS security policy, corporate endpoint tooling or quarantine flags can block a downloaded binary, and the resulting failure (SIGKILL, exit 137) gives no reason.